A bench, computational or clinical life scientist who has never used AI and wants practical training in short sessions can find it on Claude Academy. The program runs 3 hours across 40 lessons of 2 to 7 minutes apiece, mostly hands-on exercises in Claude, and it does not award a completion badge. Its name is AI Fluency for Scientists, and it is labeled beta.